**Why most settings survive a new product launch**

An administrator who sees a new Claude product appear in a Claude Enterprise deployment rarely needs to rebuild from scratch. Decisions about where the organization boundary sits, how groups and roles are arranged, what governance posture applies, which caps are set and what visibility is in place were made to serve the organization's goals, and a product release does not change those goals. The settings therefore tend to carry over as they are. Because this is only the common case, each one deserves a second look in light of whatever the new surface does differently.